Editors at a local news site want a sidebar that groups everything Claude's tools returned while it researched a story. The C# developer handled search results first and needs a checklist of the other kinds that a reply's blocks can be.

A beta reply in the C# SDK is a list of `BetaContentBlock` items, a union of 18 variants that are each narrowed with a `TryPick*` method. Seven variants are tool results unrelated to MCP:

- `WebSearchToolResult`
- `WebFetchToolResult`
- `AdvisorToolResult`
- `CodeExecutionToolResult`
- `BashCodeExecutionToolResult`
- `TextEditorCodeExecutionToolResult`
- `ToolSearchToolResult`

A further three belong to MCP: `McpToolUse`, `McpToolResult` and `McpToolListing`. A sidebar that checks only the first seven therefore skips `McpToolResult` blocks. These two groups account for ten of the 18 variants, and the remaining eight include `Text`, `Thinking` and `ToolUse`.